**Running one `ant` command under another profile**

Halfway through work on a translation-quoting tool, Wen needs the model list from a second workspace, already saved as the profile `other-ws`, without disturbing his usual setup. The `ant` CLI offers two forms, and neither changes the active profile:

```bash
ant --profile other-ws models list
ANTHROPIC_PROFILE=other-ws ant models list
```

They behave differently when `ANTHROPIC_API_KEY` or `ANTHROPIC_AUTH_TOKEN` is set in the shell. Either variable takes precedence over a profile named by `ANTHROPIC_PROFILE`, so the second command would send that credential, and `ant` would print a note on stderr saying so. With the latest version of `ant`, the `--profile` flag makes API requests ignore both variables, unless a key or token is piped to the command.

Wen's shell startup file exports an API key, so the flag form is the one that uses the `other-ws` profile for him.